**Better refusal judgment removes an old workaround**

Refusing appropriately is something Claude 4.6 and later models do much better than their predecessors. For an application that once began Claude's reply itself to avoid a bad refusal, this changes the migration plan: drop the partial assistant text and write a clear request in the `user` message, which should be enough. Keeping the workaround isn't possible on those models or Claude Mythos Preview, because the Claude API returns a 400 error for it. The workaround is a prefilled response on the last assistant turn.